An HR manager at a manufacturing plant is picking employees to help colleagues get comfortable with new AI tools. Her first instinct is to choose only the enthusiasts and leave out the supervisor who keeps raising objections. Anthropic's Enterprise AI Transformation Guide would include him. It recommends identifying and empowering change champions at every organizational level, in addition to a larger steering committee, and lists four types: respected managers who influence their peers, technical experts who understand both legacy systems and AI capabilities, early adopters enthusiastic about innovation, and skeptics whose questions reveal legitimate implementation concerns. The guide also says what champions should receive: additional training, direct access to leadership, and recognition that elevates their status while making their advocacy visible across the organization.